# Plugin availability in Claude Team and Enterprise organizations

In a Claude Team or Enterprise organization, a setting called availability governs how a plugin reaches members in claude.ai and Cowork. It determines whether members can see the plugin, whether installing it is their choice, whether it arrives already installed, and whether they must keep it on. Owners manage it in **Organization settings**.

The interface gives this one setting several names. A plugin's row menu calls it **Default access**, the table of plugins shows it as **Audience**, and the version that applies to a user group on Enterprise is **Group access…**.

There are four values, running from hidden to mandatory:

- **Not available** hides the plugin, so members see nothing and can't install it. One exception applies: a plugin that an admin added in Claude Tag can still load when Claude works in a Slack channel.
- **Available to install** lists the plugin where members can find it. Each member installs it if they want it and can remove it later.
- **Installed by default** puts the plugin in place for every member, and members can turn it off.
- **Required** installs the plugin and keeps it always on. Members can neither turn it off nor remove it.

The **Required** value reaches beyond claude.ai and Cowork. When a Claude Code session syncs the member's account plugins, a required plugin stays on in that session too.

Two kinds of plugin carry an availability setting: those the organization owns and those that come from Anthropic's catalogs. An item that a member created for their own use has no such setting.